**Reading Claude's reply in a Go program**

Getting at the answer to a Claude API request in Go takes two steps, in order: rule out an error, then read the `Content` field of the returned message.

```go
// params is an anthropic.MessageNewParams value
message, err := client.Messages.New(context.TODO(), params)
if err != nil {
	panic(err.Error())
}
fmt.Printf("%+v\n", message.Content)
```

This snippet panics on failure and otherwise prints the reply. Both `message` and `err` come from one method of the Anthropic SDK for Go, `client.Messages.New`.